`websearch` is a managed built-in tool that Claude Desktop v1.15962.0 (2026-06-25) added for third-party (3P) deployments. It let self-hosted deployments search the web, and it was available in both the Cowork tab and the Code tab. Admins set it up in managed config, where they configured Brave, Tavily, Exa, or a custom endpoint for the searches.